A training coordinator already has a two-page checklist for writing course announcements, and she'd rather not retype it into some new format so that Claude can reuse it. She works on a Windows laptop with Claude Desktop in Claude for Government.

If she is allowed to create skills, Chat can convert the checklist into a skill, a set of instructions Claude loads when a task matches. She gives Claude the checklist in Chat and asks for a file named `SKILL.md`. When Claude shows the file in the conversation, she selects **Save plugin** on it (**Save skill** on versions earlier than 19.39161.0). Because she is on Windows, saving or updating a skill this way requires Claude Desktop 4.16336.0 or later, so she checks her version first.